Which call is this reply for? A Claude Managed Agents session learns that from an ID that the client copies out of the event announcing the custom tool call. An approval or denial (`user.tool_confirmation`) carries the value under `tool_use_id`. The tool's output (`user.custom_tool_result`) carries the same value under `custom_tool_use_id`. Both replies go through `client.beta.sessions.events.send` in the TypeScript SDK. The value itself is a session event ID such as `sevt_abc123`, read from the `id` property of the `agent.custom_tool_use` event.